**Q: How do I turn on Claude fast mode? Messages API and Managed Agents.**

Fast mode, which raises output tokens per second on supported Claude models at premium pricing, is opt-in. The setting is `speed: "fast"` in both products, but it goes in a different place:

* **Messages API:** put `speed: "fast"` on the request itself.
* **Managed Agents:** put `speed: "fast"` on the agent's model object.

Pick a model that has fast mode on your platform, and check whether that model also requires the `fast-mode-2026-02-01` beta header in Messages API requests, because some do. Microsoft Foundry is the exception to the `speed` setting: there you call a deployment of a model ID ending in `-fast` and omit `speed`.